**We brought our own CA and server certificate to a Helm-installed Claude Enterprise MCP tunnel. It's archived now. How should the Secret deletion look?**

The base command, `kubectl -n mcp-tunnel delete secret mcp-tunnel tunnel-connect`, names just two Secrets, so extend it to every Secret of the install. Find them with `kubectl -n mcp-tunnel get secrets`. If that turns up `tunnel-ca` and `tunnel-tls` as well, you would run:

```bash
kubectl -n mcp-tunnel delete secret mcp-tunnel tunnel-connect tunnel-ca tunnel-tls
kubectl -n mcp-tunnel get pods,secrets
```

Add `tunnel-setup` too if it's there. The second command is your check: the output should contain nothing from this install. Renewal pods that stay on Argo CD are the one permitted exception.